PicPay appears among the plugins in the Claude marketplace on claude.com, at the address claude.com/marketplace/plugins/picpay. The listing carries an "Add to Claude" option, which opens in a new tab, and introduces the plugin with a tagline written in Portuguese: "PicPay. Seu próximo banco." In English the tagline reads "PicPay. Your next bank."